A vendor bill can go wrong in six ways that call for a flag. The price can exceed the purchase order. The billed quantity can exceed what was received. Goods can arrive with no bill to match, or a bill can arrive with no record that the goods came. The same invoice can show up twice. A field, such as the total, can be impossible to read. These six cases are the exception types listed in ap-processor, a skill in Anthropic's small-business plugin.